An operations lead at a logistics company was fielding complaints from dispatchers. Several had asked Claude to update records in the company's scheduling software, Claude had answered that it could, and the records stayed the same. The lead needed a clear rule to give the team.

The rule is that Claude does not have access to other tools or software unless they are explicitly integrated, and it holds even when Claude says otherwise. Claude can sometimes hallucinate its capabilities, claiming abilities that it lacks while trying to be helpful. Nobody had integrated the scheduling software with Claude, so Claude could not touch it, whatever it told the dispatchers. The lead's note to the team said that Claude can help word an update, but with no integration in place, a dispatcher has to enter the change in the scheduling software personally.